Marta is preparing her first pull request to the Anthropic SDK for TypeScript (`@anthropic-ai/sdk`). She has written a small piece of plumbing that only the SDK should call, plus a type that users will import, and she wants to know where each file belongs.

Dropping the plumbing into `src/lib/` would publish it. Everything in `src/lib/` is public except `src/lib/internal/`, which the package's `exports` map blocks the same way it blocks `src/internal/`.

The repository's CLAUDE.md gives each kind of code a place:

- SDK-only plumbing goes in `src/internal/`.
- Shared primitives, such as `sleep`, are in `src/internal/utils/`.
- A type that is part of the public API goes in `src/core/`.

Marta puts her plumbing in `src/internal/` and her type in `src/core/`. When her code needs to pause, she finds `sleep` already in `src/internal/utils/`.